**Can my code find out which Claude models support web search without trying a request?**

*I'm building a model picker and want to grey out models that can't use web search. Do I have to hardcode a list?*

You don't. The Models API, the part of the Claude API that describes available models, has reported this since October 6, 2026. Both `GET /v1/models` and `GET /v1/models/{model_id}` return `capabilities.server_tools`, which says whether each model accepts the web search tool and the code execution tool. For a picker, call the list endpoint and inspect `capabilities.server_tools` on each model. If you only care about one model, fetch it by ID and read the same field there.